A publisher's continuity checker looks for contradictions across a long fantasy series. The developer chops the manuscripts into small chunks and stitches the findings together, worried that a model will lose track of instructions deep into a huge input. Contradictions between distant chapters slip through the gaps between chunks.

Claude Opus 5 has a 1M token context window, the amount of material the model can work with at once. That size is both the default and the maximum. Its instruction following, tool calling, and reasoning stay consistent throughout the window. Provided the manuscripts, the instructions, and the rest of the conversation fit within 1M tokens, the developer can give Claude Opus 5 the text together and ask it to compare early chapters with late ones directly.